When a single answer from Claude Sonnet 5 might run past 128K tokens, a synchronous call cannot deliver all of it, because 128K is the ceiling on the synchronous Messages API. There is a beta path to longer results, reaching as far as 300K output tokens. It consists of submitting the request through the Message Batches API and including the beta header named `output-300k-2026-03-24`.